**We deploy across Google Cloud, Microsoft Foundry and AWS GovCloud. Will handing a refused turn to another model work in all three?**

In the first two, yes; in AWS GovCloud, not through Amazon Bedrock. Refusal handoff with Resumable Messages (header `resumption-2026-10-08`) is in beta on these platforms:

- Claude API
- Claude Platform on AWS
- Claude Models on Google Cloud, both Anthropic managed and Google managed
- Microsoft Foundry
- Amazon Bedrock, but not in AWS GovCloud
- Amazon Bedrock (bedrock-runtime), through InvokeModel only and not in AWS GovCloud

On bedrock-runtime, Converse isn't supported, so those calls need to use InvokeModel. Every platform on the list offers the feature as a beta.